Tomás maintains a Python booking service that calls Claude. When a request is slow he compares timestamps printed before and after each call, which tells him nothing about what happened on Anthropic's side.

OpenTelemetry tracing fits his problem. The Claude Cookbook recipe "Trace Claude API requests and Managed Agents sessions with OpenTelemetry" (October 2026) shows that the Anthropic Python SDK emits OpenTelemetry spans, the units that make up a trace, for Messages API requests, streams, tool-runner loops and Claude Managed Agents sessions. The recipe reads those spans attribute by attribute. Tomás would then take two steps: export the SDK's spans to an OTLP backend, and add a Console destination. With the Console destination in place, the Claude API's server-side spans join the same trace as his client-side spans.